Getting money back for a plan paid on Claude for iOS and stopping future charges are two separate tasks, since asking for a refund leaves the subscription running until it is also cancelled. For the refund, the subscriber uses the Apple Account that made the purchase, opens "I'd like to," picks "Request a refund," gives a reason, clicks "Next," selects the Claude subscription and clicks "Submit." All of this, including later status checks, takes place on Apple's site reportaproblem.apple.com.